**Remove RBAC Group Member (Claude API, beta)**

Remove RBAC Group Member is a beta endpoint of the Claude API that takes one User out of one RBAC Group in an organization. Its method and path are:

```
DELETE /v1/organizations/rbac_groups/{rbac_group_id}/members/{user_id}
```

The path names the group first and the User second. The endpoint belongs to the RBAC Groups API, which only Claude Enterprise organizations can use. It does not work on groups provisioned by an identity provider (source type `"scim"`), because the API cannot modify the membership of those groups.